A restaurant group's menu-costing agent logs `model_request_failed_error` on its main conversation. The developer marks the job dead and walks away, then finds that supplier price checks ran on for a long while afterward.

The agent runs on Claude Managed Agents (beta, header `managed-agents-2026-04-01`) with async tools, where scripts make its tool calls. The two documented causes of `model_request_failed_error` are both stops on the primary thread, since each is an `exhausted` error from a model request, that is, a `session.error` whose `retry_status` has the type `exhausted`. They aren't among the errors that end scripts.

After this kind of stop, scripts stay open with no time limit, their new calls can run, and the thread stays `running` while they work, so runtime accrues. A follow-up message leaves the scripts open, and the agent can read it before they end. Abandoning the job takes an interrupt, which ends the scripts and closes their open calls.